The CAISey rules in Anthropic's Claude for Financial Advisors plugin define how Claude finds the household it was handed among those that CAISey, CAIS's assistant, lists when it asks which one is meant. Claude compares names while setting aside case, spacing, punctuation, a leading "the", the word "household" and a middle initial. The file's own examples treat "the Vasquez household" as "Vasquez Household" and "Isabel Vasquez" as "Isabel R. Vasquez".